Bidders at a live antiques auction ask a Claude API assistant about each lot while the bidding runs, and a late answer is useless to them. The auction house is willing to pay more per question, and the developer needs a way to say how much more.

The cost question in `/claude-api latency-optimize`, "Can cost per task go up?", has two options looser than the default "No extra cost":

- **Up to double today's cost:** total cost per task stays within twice today's figure.
- **No cost limit:** latency is the priority, whatever each task costs.

A house that accepts a higher but capped bill picks the first, and one that cares only about speed picks the second. These limits concern cost per task. Spending on test runs is a separate matter: nothing billed runs without a yes or a budget the developer named.